**Q: I'm looking through Anthropic's knowledge-work-plugins repo on GitHub. Does the Zoom plugin have anything on why an embedded meeting in the browser feels slow?**

Yes. The partner-built Zoom plugin, under `partner-built/zoom-plugin`, includes a Meeting SDK reference titled "Web: Performance and CPU (Meeting SDK)". The file is `skills/meeting-sdk/web/references/web-performance-cpu.md`. Its opening claim is that common "meeting web" questions about the Zoom Meeting SDK boil down to two things: resource usage and rendering constraints. The rest of the reference is organized in three short parts, covering what to clarify about the integration, general levers for performance, and practical checks to run.